Noor leaves Claude Code refactoring overnight in `acceptEdits`, the permission mode that accepts file edits automatically. By morning the session has sat for hours on a single question about a shell command. She likes how her current mode treats edits and doesn't want to give it up.

The `permissions.denyInsteadOfPrompting` setting solves the stall. When it is `true`, Claude Code denies calls that would wait on a permission prompt, so an unattended session keeps working. It belongs in user settings or managed settings:

```json
{
  "permissions": {
    "denyInsteadOfPrompting": true
  }
}
```

She had considered `dontAsk`, which auto-denies calls that would prompt, but that is a permission mode of its own and would replace `acceptEdits`. The `denyInsteadOfPrompting` key works with whichever permission mode the session is in.